**How to remap prompt-editing keys in Claude Code**

1. Run `/keybindings` inside Claude Code. This opens `~/.claude/keybindings.json`, creating it first when needed.

2. Check the defaults for the `Chat` context, which is the main chat input area, so you know what you are changing:

| Action | Default key | Effect |
| :- | :- | :- |
| `chat:submit` | Enter | Submits the message |
| `chat:newline` | Ctrl+J | Inserts a newline without submitting |
| `chat:cancel` | Escape | Cancels the current input |
| `chat:undo` | Ctrl+_ or Ctrl+Shift+- | Undoes the last action |
| `chat:stash` | Ctrl+S | Stashes the current prompt |
| `chat:externalEditor` | Ctrl+G or Ctrl+X Ctrl+E | Opens an external editor |

3. Add a `Chat` block. Mapping a keystroke to an action name binds it, and mapping a keystroke to `null` unbinds it. A keystroke can also map to `command:<name>`, an action with no default key that runs the slash command `/<name>`.

```json
{
  "bindings": [
    {
      "context": "Chat",
      "bindings": {
        "ctrl+e": "chat:externalEditor",
        "ctrl+s": null,
        "meta+g": "command:compact"
      }
    }
  ]
}
```

4. Save the file and go back to the session. Claude Code notices the change and applies it without a restart.

With this block in place, Ctrl+E opens the external editor from the chat input, Ctrl+S is unbound and no longer stashes the prompt, and Meta+G runs `/compact`. The first line reaches one more place: the dispatch input in agent view follows the single-keystroke bindings of `chat:externalEditor`, and Ctrl+E is a single keystroke.